**Building a runner from scratch for Claude API evals. One output file or several?**

Use two, and split them by one test: did the attempt produce scorable output?

- `results.jsonl` holds the attempts that did.
- `errors.jsonl` is a sidecar for the attempts that never did.

Tag every `errors.jsonl` entry with a failure class. There are three: harness/serving error, timeout, and served-model mismatch, which means that the model serving the request wasn't the one you asked for.

Two outcomes look like errors but stay out of the sidecar. A response cut off at `max_tokens` produced output, so it is a result row marked `status: truncated`. A refusal is a graded outcome that you record as its own metric.